**Enterprise Frontier Safeguards stays off at approval**

Enterprise Frontier Safeguards (EFS) is a beta feature that only companies approved by Anthropic can turn on. For companies that apply through the Verification Portal on Claude Platform, Claude Platform on AWS or Claude Models on Google Cloud (Anthropic managed), a positive decision establishes eligibility and nothing more. EFS begins to operate after the company has done two further things: accepted the terms and set up a workspace. With either one outstanding, the feature isn't on.